**Application-default access token for List Events on Google Cloud**

A Google application-default access token is the credential in the List Events request on Google Cloud (Anthropic managed). List Events is the Claude Managed Agents beta endpoint that returns a session's events. The command `gcloud auth application-default print-access-token` prints the token, and curl sends it as the bearer token:

```bash
-H "Authorization: Bearer $(gcloud auth application-default print-access-token)"
```

On the Claude API the same header carries `$ANTHROPIC_API_KEY` instead.